`inferenceVertexCredentialsFile` is a Vertex connection key in the managed configuration of Claude Desktop on 3P (third-party). The app labels it "GCP credentials file path". It is a string, available since version 1.2581.0, and it holds the full path to a service-account JSON file. Leaving the key unset makes Claude Desktop use Application Default Credentials instead. The key is marked "Consent required", so by default a value delivered by a bootstrap server, which supplies configuration to the app, applies only after the user approves it, unless machine-scoped device management set that server's address.